**`exp`, `nbf`, `iat` and the allowance for skew**

`exp`, `nbf` and `iat` are the JWT timestamps that Workload Identity Federation on Claude Platform validates during a token exchange. `exp` must lie in the future, while `nbf` and `iat` must lie in the past. Anthropic applies a 30-second skew window to these checks. If the clock on the workload host has drifted, a token that is valid in every other respect is rejected.